An estimator has received only a drawing for a machined bracket and needs realistic setup and cycle times before pricing it. In Anthropic's Claude for Manufacturing plugin, the quoting chain handles a drawing-based request for quotation by building the part in Autodesk Fusion from the drawing's dimensions, tolerances and notes. It then shows her the model, its reading of the tolerances and the operation list, and waits for a yes. After approval it derives setup hours and cycle time for each operation. Where her cutting data is on file, those hours come from the CAM toolpath; otherwise they come from the part's features. Connecting Fusion means enabling **Fusion MCP Server** in the desktop app under *Preferences → General → API*, with a document open. If her shop has no Fusion, the chain still runs a rung lower on its ladder of estimating sources, and it says so.